The Glean plugin for Claude includes six agents, each named for its job. They are activity-analyzer, codebase-navigator, doc-reader, enterprise-searcher, meeting-analyzer and people-finder. These agents are listed as a group separate from the plugin's six skills and two hooks on its page in the Claude plugin marketplace.